A team may want people to keep editing Claude Tag instructions in claude.ai or Slack while the Anthropic Terraform provider manages the rest of a channel or workspace. By default, each apply reverts those edits. Terraform can be told to leave the setting alone, with one exception: the resource's first apply clears an omitted setting regardless. For Claude Tag's beta API, open only to Claude Enterprise organizations, the method is to list the setting in the resource's `lifecycle` block, as in `ignore_changes = [settings.instructions]`.